When a developer submits many Claude requests together and returns later for the answers, the submitted inputs have to wait on the server for processing, and the generated outputs have to wait there for collection. Storage of both is needed through batch completion and result retrieval. The requirement follows from asynchronous processing, the working mode of the Message Batches API (`/v1/messages/batches`).